Nine metrics summarize a company's financials and valuation on the first page of an initiation report built with Anthropic's equity-research plugin. Two are in millions of dollars: Revenue ($M) and EBITDA ($M). Three are percentages: Revenue Growth (%), Gross Margin (%) and EBITDA Margin (%). One is in dollars: EPS ($). The remaining three are multiples: P/E (x), EV/Revenue (x) and EV/EBITDA (x). Together they are the rows of the Page 1 financial and valuation metrics table in the initiating-coverage skill's report template, in the anthropics/financial-services repository.